**The LaunchDarkly Plugin for Claude: An Overview**

The LaunchDarkly plugin is listed in the Claude plugin marketplace, where it is described as providing "LaunchDarkly agent skills and MCP servers for feature flag management, AgentControl, and metrics." It has two parts. The first is a connection from Claude to LaunchDarkly's hosted MCP (Model Context Protocol) server, located at mcp.launchdarkly.com. The second is a collection of skills for two areas, CodeControl and AgentControl. The stated aim is that a user can control releases, experiments, and AI behavior in production without leaving the editor.

CodeControl concerns application code and the feature flags that switch parts of it on or off. With these skills, Claude creates flags that follow the patterns already present in the codebase and wraps new code in them. Claude also manages targeting, rules, and progressive rollouts in each environment.

AgentControl concerns the user's AI agents. Here Claude creates and updates configs for those agents and tries different models and prompts as variations of a config. It attaches tools for function calling and targets variations to the right users.

Getting started takes three steps: install the plugin, sign in to LaunchDarkly when prompted, and ask Claude for what is needed. Requests are written in ordinary language. Two examples from the plugin's listing are "Which flags are stale and safe to remove?" and "Roll out new-checkout to 10% of users in production." A user who already knows which skill is wanted can also call it directly in this form:

```
/launchdarkly:<skill-name>
```